**Questions and answers on reporting with Adobe Customer Journey Analytics in Claude**

*Where is the plugin listed?*
It appears in the Claude marketplace under the name Adobe Customer Journey Analytics, at claude.com/marketplace/plugins/adobe-cja.

*What does it let a user do?*
A user can reach their Adobe Customer Journey Analytics data from inside Claude and run reports with their own metrics, dimensions and segments.

*Which tool has "report" in its name?*
One tool does, `run_Report`. It is also the only tool on the listing that starts with `run_`.

*Is there a search tool?*
Yes. The plugin includes `search_Dimension_Items`, the single tool whose name starts with `search_`.

*Which tools start with `list_`?*
Three of them do: `list_Component_Usage`, `list_FrequentlyUsedWith` and `list_SimilarTo`. The marketplace listing places them directly after `run_Report` and `search_Dimension_Items`.

*Is the plugin meant only for asking questions in a conversation?*
No. The marketplace listing also describes programmatic querying of metrics, dimensions and segments. The stated purpose is to "integrate cross-channel journey data from Adobe Customer Journey Analytics into your AI agents, workflows, and applications."

*Does the listing mention custom analysis methods?*
It does. According to the listing, users can build analysis pipelines that match their own methodology, which it presents alongside the integration of journey data into agents, workflows and applications.